Lena is prototyping a recipe planner on her laptop. Her MCP App runs on a local server and puts the planner's website in an `<iframe>`, but Claude never shows the site. She wonders whether publishing the connector under a Community listing would fix it.

It would not. For embedded sites, meaning websites that an MCP App loads inside its view, Claude blocks the origin both for a local server and for a directory connector with a Community listing in the Connectors Directory.

One route works from her own machine. A server there that Claude reaches through a tunnel URL counts as a custom connector, the kind a user adds by URL. With a custom connector, a site loads only after the user allows its origin in a conversation. That option is available to a limited set of organizations, and not in every conversation.